**Reusing Claude Console know-how for EFS on Bedrock**

*I learned how EFS storage and keys work from Anthropic's guide at my last job. The new team runs Claude on Amazon Bedrock. Can I just follow those same pages again?*

Switch to AWS's instructions for this one. Apart from its Bedrock setup page, the other pages in Anthropic's guide to Enterprise Frontier Safeguards (EFS) describe the Claude Console, and EFS on Bedrock is set up through AWS rather than there. For storage, keys, and Safety Cases, go by [AWS's setup guide](https://docs.aws.amazon.com/bedrock/latest/userguide/anthropic-efs-enterprise-data-controls.html). What you remember may also not match in the details: EFS on Bedrock is in beta, and some controls and data retention can differ from Anthropic's description during that period. AWS can tell you where.